`CLAUDE_CODE_REMOTE_SESSION_ID` gives a wrapper script on a Claude Code self-hosted runner the session ID in tagged `cse_...` form, and `CLAUDE_CODE_REMOTE_SESSION_UUID` gives the same ID as a canonical UUID for systems that key on UUIDs. Lifecycle hooks see that session as `CLAUDE_RUNNER_SESSION_ID` in `session_...` form, and the UUID variables match across wrappers and hooks. Swapping the `cse_` prefix for `session_` yields the ID shown in the session URL:

```bash
url_id="session_${CLAUDE_CODE_REMOTE_SESSION_ID#cse_}"
```

Self-hosted environments are in public beta on Team and Enterprise plans.